**Finishing overnight jobs without raising the setting**

A clinic scheduling product has a nightly coding agent on Claude Sonnet 5.5 that often halts with a question nobody is awake to answer. The team wants to keep `effort`, the Claude API control for how much the model thinks, at `medium`.

A system prompt addition keeps the model working:

```text
Keep working until everything the user asked for is done, and only stop to ask when you can't go on without the user or before a risky step.

When the work the user asked for is done and checked, stop and report. Don't add features, tests, files, docs, or refactors that weren't asked for. If you think one would help, mention it at the end instead of doing it.
```

Claude Sonnet 5.5 then carries more work through at `low` and `medium` effort, so those sessions last longer and cost more. The team's own rules on risky or irreversible actions must stay in the system prompt, because this text does not replace them.